Tomasz maintains an internal assistant with two prompt hooks, one for when a user's prompt is submitted and one for when it is expanded. He wants a single helper function to build the output of both, but the switch for suppressing the original prompt was available on only one of them, so he kept two code paths.

Upgrading the Claude Agent SDK for TypeScript removes the mismatch. Version 0.3.238 added `suppressOriginalPrompt` to the output of `UserPromptExpansion` hooks, matching `UserPromptSubmit` hooks, which already offered it. From that version on, Tomasz can return `suppressOriginalPrompt` from either hook and drop the special case. Before 0.3.238 the field was not part of `UserPromptExpansion` hook output, so he should require at least that version in the project.